Incognito chats in Claude Desktop on 3P stay out of history, memory, and search, and they are temporary. One on the user's computer is deleted when Claude quits or restarts; after a crash, it is deleted when that user starts Claude again. It is also deleted after 30 unused days, or after the period in `chatSessionRetentionDays` if that key is set. Turning off `incognitoChatsEnabled` stops new incognito chats, and existing ones are still deleted.